**I'm hunting for the Claude Desktop settings for trace export, chat ratings and how often config gets re-checked. I thought "Telemetry & updates" would only cover app versions and crash data. Where are they?**

They are in that same category. In Claude Desktop on 3P, Telemetry & updates includes these managed-configuration keys, listed with their names in the app:

- `rateChatsEnabled`: Rate chats
- `otlpContentCapture`: Content capture
- `otlpTracesEnabled`: Export traces
- `otlpAttrMaxChars`: Telemetry attribute length limit
- `relaunchEnforcementHours`: Configuration relaunch window
- `configRecheckIntervalMinutes`: Configuration re-check interval
- `disableLocalConfigCache`: Keep only your organization ID and restrictions on disk

The three you asked about are `otlpTracesEnabled`, `rateChatsEnabled` and `configRecheckIntervalMinutes`. All seven keys also work with the Admin Console.